**Our Claude Desktop profiles have `trustBootstrapLocalExec`, but a colleague says the key is `trustBootstrapDelivery`. Who's right, and do I need to redeploy?**

Both names refer to the same key. Claude Desktop v1.26832.0 (2026-08-06) renamed `trustBootstrapLocalExec` to `trustBootstrapDelivery` for third-party (3P) deployments. The new name reflects a wider scope: the key now covers sign-in targets as well as helper scripts and connectors. No redeployment is forced on you, because the previous name continues to work in existing profiles. Your colleague is using the current name, which is the one to write in new profiles. Setting it to `true` accepts items in the one-time bootstrap consent prompt for everyone in advance.